**New to building Claude Code plugins. Is there some kind of lint step I can run before sharing mine?**

There is a validator, and it works on both plugins and marketplaces (the catalogs Claude Code installs plugins from). From your shell, run:

```shell
claude plugin validate <path>
```

Inside a Claude Code session, the equivalent is `/plugin validate <path>`.

When it finds errors, it prints `Found N errors` and `Validation failed`, and it exits with code 1, which a script can check. Fix what it reports, then run it again. Keep repeating that after every fix until the output shows no errors.